**I have a slow custom lookup tool that returns `tool_reference` blocks. My plan was to mark it running and send the references afterward. Any catch? Sometimes Claude's code calls my tools, too.**

Two catches, and both rule out async on the Claude API.

First, a call whose result contains `tool_reference` blocks can't be async. Those blocks aren't allowed in a running result (`"status": "running"`) or in a late result (one sent later for the same call). Let the lookup finish, then send the blocks in one final result as the call's first result.

Second, a call that Claude's code made through programmatic tool calling can't be async either. That holds even when the tool is a custom tool that the request defines.